**We run a parent organization with several linked child orgs on Claude Enterprise. Can one key read a child org's plugin marketplace?**

Yes, with the right key. The Get Plugin Marketplace endpoint has an optional `organization_id` query parameter. It works this way for a key with the `read:org_audit` or `read:compliance_org_data` scope that was created for all of a parent organization's linked organizations. Such a key can name a child of that parent, and the request reads the child instead of the organization where the key was created. Supply the child's UUID or its `org_`-prefixed ID:

```
GET /v1/organizations/plugin_marketplaces/{marketplace_id}?organization_id=$CHILD_ORG_ID
```

Other keys may pass only their own organization's ID. The `read:compliance_org_data` scope is accepted only while the Compliance API is enabled.